**I'm new to this. Can Claude Code help me write up a threat model so my security scans have more context?**

The Claude Security plugin has a command for that. Start Claude Code at your repository's root and enter:

```text
/claude-security:threat-model
```

It drafts a threat model, which is a file that you can hand to later scans. Claude begins by reading your code and any scan report. Next it asks about your system and about what else it may read: folders, your connectors, or text that you paste. Be careful with the last two. Search terms sent to connectors leave your machine, and content from connectors or pasted text can mislead Claude. Check the draft before saving, because a wrong statement can hide a vulnerability from a later scan.